**Sending a dozen photos at once**

In mid-2024, a property manager wanted Claude to compare twelve photos of an apartment in one go. She had been uploading them in the claude.ai chat interface in several small batches, and she asked a developer friend for a way to submit the whole set together.

The Claude API suited that batch. The evaluation in the Claude Cookbook's Retrieval Augmented Generation guide (July 2, 2024, based on Claude 3-era documentation) recorded that the Claude API allowed up to 20 images per request, while claude.ai was limited to 5 images per turn. Twelve photos therefore fit in one API request, whereas claude.ai needed at least three turns.

File size limits differed too: 5MB for API uploads and 10MB for claude.ai uploads. All of these figures describe the limits at that time.